An online furniture store's support agent looks up orders and issues refunds through custom tools, and refunds need a supervisor's sign-off. Most answers go through, but one refund result came back with a 400 error. The client had sent the refund's outcome before it reported the supervisor's approval.

In Claude Managed Agents (beta, header `managed-agents-2026-04-01`), async tools let the agent keep working while tool calls run. The client can send results and confirmations while the session is `running` and in any order, so a quick order lookup can be answered ahead of an earlier, slower one.

There is one exception. A custom tool call that needs confirmation, meaning its `evaluated_permission` is `ask`, must get the confirmation first:

```text
user.tool_confirmation
user.custom_tool_result
```

Sending the result before the confirmation gets a 400 error.